**Granting the VM logon right with Intune**

*We manage Windows with Intune, no GPOs. How do I give Claude Desktop's virtual machine the logon right it needs?*

In Intune or another MDM, use the `UserRights/LogOnAsService` setting in Microsoft's UserRights Policy CSP. Claude Desktop's virtual machine runs under an account in the built-in `NT VIRTUAL MACHINE\Virtual Machines` group, which needs the **Log on as a service** user right. Add that group to the setting, written as its SID with a leading asterisk:

```
*S-1-5-83-0
```

Check your Windows versions first. Microsoft lists this setting for Windows 11, version 22H2 with KB5053657 and later, and for Windows 11, version 24H2 and later. When the changed policy has reached a device, run the readiness check and confirm that **VM service logon right** reads "SeServiceLogonRight granted".